Of 200 batched Claude API requests, imagine that 199 are sent as paid by your organization and one is marked for a customer, Acme, to pay. The 199 run normally and are billed to you as usual. Only Acme's request is refused: nobody is charged for it, and it ends `errored` with an `invalid_request_error`. This is how a message batch treats requests that try to use Linked billing, the beta Claude Platform OAuth feature for charging a customer's Claude organization, which Message Batches don't support.